**I'm mocking the Claude API's role lookup for our tests. I assumed role IDs were plain integers and the dates were Unix seconds. Is that close?**

Neither assumption matches the example response for Get RBAC Role (`GET /v1/organizations/rbac_roles/{rbac_role_id}`). The ID there is a string that begins with `rbac_role_`, and `created_at` and `updated_at` are timestamp strings rather than numbers:

```json
{
  "id": "rbac_role_016J8xVtKpDq3Wy9ZmN2hR4s",
  "created_at": "2024-10-30T23:58:27.427722Z",
  "updated_at": "2024-10-30T23:58:27.427722Z"
}
```

That excerpt shows only the three fields you asked about, and the full example also has `display_name`, `source` and `type`. The endpoint is in beta and is part of the RBAC Roles API for Claude Enterprise organizations only.